**Checklist: writing up prompt-edit results from a Claude cost search**

After a round of prompt edits to a Claude-powered app has been scored on an eval, check the report against these items before sharing it.

1. **Name the metric behind every tie.** "Tied" depends on what was measured. One measured ablation produced an exact tie on the held quality gate, the criterion a variant had to maintain, while the partial-credit diagnostic shifted. Write "tied on the quality gate" rather than "no difference."

2. **Show reply length beside any brevity saving.** A brevity cap lowers spend because replies get shorter. Present it as a reply-quality tradeoff for the product owner to judge, and put the change in median reply length next to the cost reduction.

3. **Call out instructions that trigger actions.** These were the expensive patterns in measured evals. "Verify twice" raised per-case cost by 48% through duplicate lookups and re-deliberation, and "be maximally thorough" raised it by 39% through unneeded tool calls. The pair cost roughly twice as much as all other measured cost-adding patterns combined. State whether the prompt contains anything similar and what the eval showed after the edit.

4. **Say whether the product is latency-bound.** Streamed tokens are latency that users perceive directly, so output tokens control waiting time as well as cost. In a latency-bound product, prompting for fewer output tokens deserves higher priority.

5. **Label the strength of outside evidence.** One customer self-reported cutting output tokens by about 11% with quality flat or up. That is a practitioner report and not a benchmark measurement, and the write-up should describe it that way.

6. **Separate reference figures from your own.** The percentages above indicate the shape of likely results. Only measurements on the app's own eval support a decision.